Removing a mounted file mid-session in Claude Managed Agents (beta) takes two identifiers: the session's ID and the file's resource ID. That second value is the `id` you got back from adding or listing session resources. Both go into the path of `DELETE /v1/sessions/{session_id}/resources/{resource_id}`. CLI users run `ant beta:sessions:resources delete`, and Python code makes the request like this, where `resource` came from an earlier add:

```python
client.beta.sessions.resources.delete(resource.id, session_id=session.id)
```